**Q: When Claude builds a company profile slide with the strip profile skill, what goes in the upper half? I'm trying to work out where the business description belongs versus the competitive stuff.**

They go in separate quadrants. In the first-page layout of the fsi-strip-profile skill, which ships in the investment-banking plugin of Anthropic's anthropics/financial-services repository, the top-left quadrant is Company Overview. It holds the headquarters, when the company was founded, key stats and a business summary.

The top-right quadrant is Business & Positioning. That one covers revenue drivers, products and services, competitive position and growth drivers. The business summary therefore sits on the left, and the competitive material sits on the right.